**Bringing details from an old conversation into a new Claude chat**

Starting a fresh chat does not have to mean retyping what was already explained to Claude in an earlier one. A person on Pro, Max, Ultra, Team or Enterprise can ask Claude to go through past conversations, find what is relevant and draw on it in the chat now open. That saves supplying identical information again and again. The feature requires one of those paid plans and is called chat search, or searching past chats.